Before a planning meeting, an engineering manager named Hana hears that Model Context Protocol (MCP) tools will be able to state that a parameter is a file. She must decide whether her team can count on that as settled protocol behavior.

She cannot yet. The MCP File Uploads Working Group plans to specify two things: a minimal, schema-level mechanism for declaring file inputs, and the wire format for delivering them. That plan is anchored on the proposal SEP-2356, "Declarative file inputs." The group's charter, last changed on 2026-10-21, lists SEP-2356 with Draft status, which makes it a proposal and not an accepted part of the MCP specification. Hana's team can read the text in pull request 2356 of the `modelcontextprotocol/modelcontextprotocol` repository on GitHub and treat its contents as provisional.